**Hiding deleted users in a per-actor usage report**

Deleted users appear by default in a token usage report grouped by actor. Removing them drops only `user_actor` rows marked `deleted: true`; null actors and every other actor type remain. A page shorter than `limit` does not then signal the end of the data, so rely on `has_more` and `next_page`. The switch is `exclude_deleted_users`, which works only with `group_by[]=actor` on the Claude API's Get Token Usage By Dimension endpoint (beta).

```
GET /v1/organizations/analytics/usage?starting_at=2026-03-01T00:00:00Z&group_by[]=actor&exclude_deleted_users=true
```